A "thinking" indicator in a user interface needs a moment to switch on and a moment to switch off, and Claude Managed Agents (beta) supplies both without exposing the thinking text. The `event_start` marks the beginning of a thinking block, and a buffered event with no thinking content later concludes the preview. Between them, no `event_delta` events arrive. A connection receives the starting signal by passing `agent.thinking` as a value of the `event_deltas[]` query parameter.